**Pinterest Ads Optimizer - Automations.app: scope and review skills**

Pinterest Ads Optimizer - Automations.app is a plugin listed in the Claude marketplace on claude.com. Its listing describes it as "12 read-only Pinterest Ads skills for campaign audits, creative, keywords, Shopping, Performance+, attribution, budget pacing, and testing." Each skill in the plugin has its own identifier and handles one kind of Pinterest advertising task. All twelve carry the read-only description.

Three of the skills examine how existing advertising is doing, and each one looks at a different part of it.

The first, `pinterest-ads-campaign-audit`, audits Pinterest Ads performance at two levels, the campaign and the ad group. Its yardstick is the business objective, so results are judged against what the business set out to achieve.

A second skill, `pinterest-ads-audience-placement`, is diagnostic. According to the listing, it diagnoses Pinterest audience and placement performance, and the evidence that it works from is comparable ad group reporting.

The third, `pinterest-ads-catalog-shopping`, turns to products. It reviews three things: Pinterest Catalogs, product groups and Shopping ads. The purpose of that review is to find practical fixes of two kinds, feed fixes and merchandising fixes.

Two of these skills line up directly with areas in the plugin's summary. Campaign audits correspond to `pinterest-ads-campaign-audit`, and Shopping corresponds to `pinterest-ads-catalog-shopping`. Audience and placement are not named in the one-line summary, but they have a dedicated skill among the twelve.